Oleksandr publishes a Claude Code plugin from GitHub and pushes small fixes most days. Users keep reporting bugs he fixed weeks ago, so he has started telling them to reinstall. His manifest contains this line:

```json
"version": "1.0.0"
```

That line is the cause. For a marketplace added by source, with any source type except `command`, the manifest's `version` comes first when Claude Code computes a plugin's version. A pinned string keeps every user on the cached copy until the author changes it, however many commits are pushed.

Oleksandr has two options. He can change the string each time he wants users to receive a release. Or he can let users track commits by leaving `version` out of both the manifest and the marketplace entry, in which case a `github` source is versioned by its commit SHA shortened to 12 characters.